# Code review: lowering `max_tokens` to cut a triage agent's bill

A pull request changes the Python settings for a bug-triage agent that calls Claude Opus 5.5 through the Messages API. These are application constants, and `MAX_TOKENS` is sent as the `max_tokens` parameter.

```python
MAX_TOKENS = 50  # lowered to save money
ANSWER_FORMAT = "Write a memo with six headed sections."
```

**Comment on line 1.** This won't make Claude Opus 5.5 more economical. The model cannot see `max_tokens`, so it does not shorten its work to fit. Turns that needed more room are thrown away, and they are billed anyway. Thinking tokens count toward the cap too, and many Claude models think by default, so a cap this tight can end a response before any text appears, even when the answer is one word. A larger cap is not a charge in itself, since billing follows the tokens generated. Please restore the headroom and try a lower effort level. Effort governs how much the model thinks, calls tools and verifies its work; the model can see it, and lower levels usually generate fewer tokens.

**Comment on line 2.** The format is a better place to save. On Claude Opus 5.5, output tokens cost five times as much as input tokens (the same ratio holds on Claude Haiku 5.5, Claude Sonnet 5.5, Claude Fable 5.2 and Claude Fable 5.1). In an agent loop, whatever the model writes is also resent as input on each later turn.

Anthropic tested a small bug-triage agent on an earlier model: a six-section memo cost $1.40 USD per run, two lines cost $0.57 and one line cost $0.49. All three were 78% to 85% correct, within run-to-run noise.

```python
ANSWER_FORMAT = "Give the final answer in one line."
```